Per-session secrets, which sandboxes on Daytona, Modal and Vercel receive in the claude-quickstarts self-hosted sandboxes examples for Claude Managed Agents, arrived in SDK version 0.124. That is the release the examples set as their minimum when they moved out of claude-cookbooks, up from 0.97. The raised floor covers two packages alike: `anthropic` and `@anthropic-ai/sdk`.